A target passed to `/claude-api latency-optimize` supplies both the metric and the percentile:

```
/claude-api latency-optimize p90 under 10 s
```

Here p90 is the 90th percentile of the wait. The subcommand first checks that the timing data for the Claude API application can show that percentile at all, then starts from the changes that move it. For every result it states plainly whether the target is met. Once one result meets it, the developer decides whether to keep going.